An office administrator at an architecture firm looks after the team's shared presentations. She wants to know whether she could ask from Claude how things are arranged: which team areas and folders exist, and who the members are.

Among the tools of Pitch, a presentation plugin in the Claude marketplace, five deal with workspace information. They are `get-workspace-info`, `get-teamspace`, `list-teamspaces`, `list-folders` and `list-workspace-members`. Between them, the names cover the workspace as a whole, its teamspaces, its folders and its members. Pitch's listing also says that users can organize their workspace. Two more tools appear in the plugin's list as well, `get-job` and `list-pitch-skills`. She can see every tool name at claude.com/marketplace/plugins/pitch, where the "Add to Claude" button is also found.